**Questions and answers: tool settings on a Claude Managed Agents agent (Java SDK)**

*Where do tool settings live?*
They live on the agent toolset, which is passed to `AgentCreateParams.builder().addTool(...)` when the agent is created through `client.beta().agents().create(...)`. The toolset is built with `BetaManagedAgentsAgentToolset20260401Params.builder()`. Its `.defaultConfig(...)` method holds default settings, and each `.addConfig(...)` call holds the settings for one tool.

*My agent is a general helper. Shouldn't it be able to browse, just in case?*
No. A general-purpose or open-ended job keeps `web_fetch` and `web_search` off. Enable them only when the job, as it was described, needs the web. If you build the agent for someone else, tell them how to switch the tools on.

*What does "off" look like in code?*
It takes one config per web tool:

```java
var toolset = BetaManagedAgentsAgentToolset20260401Params.builder()
    .addConfig(BetaManagedAgentsWebFetchToolConfigParams.builder().enabled(false).build())
    .addConfig(BetaManagedAgentsWebSearchToolConfigParams.builder().enabled(false).build())
    .build();
```

Changing `enabled` to true on either config turns that tool on.

*A tool call is waiting for approval. Who responds?*
With the `auto` permission policy (Java SDK 2.63.0 or later), a tool call can pause until it is approved. The response comes from your application, in the loop that streams the session's events.

*Can the loop simply approve everything so that runs finish?*
It should never reply `allow` to every paused call. When no person is watching the run, the reply is `deny`.